**Q: Can one Claude Code artifact mix information from different places, or is it limited to the code?**

One page can draw on several kinds of material at once. An artifact is a live web page that Claude Code builds from the full context of a session, and Anthropic illustrates the mixing with a single incident page. From the code, that page takes the failing test and the function behind it. A connected monitoring tool supplies the error spike. The root-cause reasoning comes from the session that the user just ran. All three appear together on the same incident page.